At some point a vendor may change its API after the maintainer of a community MCP server has moved on, and whoever wired the server in then owns code that someone else wrote. The options are to set aside budget for that day or to fork the server so that the customer controls it, and the warning must reach the customer ahead of the wiring. Claude for Manufacturing's custom-connector skill lists this as the repercussion of stopping at Tier 2 of its seven-tier access ladder.